Aisha is building an internal dashboard that draws arrows between Claude Code sessions that passed messages to each other. She planned a column for the message body, but her parser finds no such field in the records.

The field does not exist. The Compliance API activity `ccr_cross_session_message_accepted`, emitted when a message from a user's Claude Code cloud session is accepted into another of that user's sessions that requires a trusted device, does not record the message text. It carries identifiers instead:

```json
{
  "type": "ccr_cross_session_message_accepted",
  "message_id": "csev_01HX...",
  "sender_session_id": "cse_01HX...",
  "target_session_id": "cse_01HX..."
}
```

`message_id` identifies the message as it appears in the receiving session's transcript, `sender_session_id` is the session that sent it, and `target_session_id` is the one that received it. Aisha drops the body column and draws her arrows from the two session IDs returned by `GET /v1/compliance/activities`.